**Analytics permissions ignore workspace ARNs on Claude Platform on AWS**

Attaching a workspace ARN to the permissions for usage and cost analytics accomplishes nothing on Claude Platform on AWS. Access to the Usage and Cost Analytics API is scoped to the account and is granted with `Resource: "*"`. What a policy can choose is which of the two routes to allow. Calls to `GET /v1/organizations/analytics/cost` need `ListAccountCost`, and calls to `GET /v1/organizations/analytics/usage` need `ListAccountUsage`.